**Q: Event categories in claude-for-legal's `matter-update` skill: how many, and what if mine doesn't fit?**

There are seven. The `matter-update` skill, which logs dated events on a litigation matter in the litigation-legal plugin of anthropics/claude-for-legal, has Claude offer these event types:

- Procedural
- Discovery
- Substantive
- Strategy
- Risk re-assessment
- Stakeholder
- Administrative

An event that matches none of them can be given a freeform type, which the skill allows "if none fits." The choice affects the rest of the update, because the skill tells Claude to prompt only for the log fields that the chosen event type is likely to affect.